"Deliverables Expected", a list in the sample REST API prompt of Anthropic's guide "Scaling agentic coding across your organization", names eight things for Claude Code to produce. The first four are a complete Express.js application with all endpoints implemented, a PostgreSQL schema with setup scripts, a comprehensive test suite with high coverage, and API documentation as a Swagger/OpenAPI spec. The other four are a README with setup instructions and API usage examples, Docker configuration, example environment configuration files, and a Postman collection for API testing.